To inspect a Claude Code installation without changing anything, use the read-only diagnostic that runs from the shell:

```bash
claude doctor
```

If the goal is to have setup problems both found and fixed, the tool for that lives inside a Claude Code session instead. There, the checkup is started by typing `/doctor`.